A program evaluator must choose between emailing a checkbox questionnaire to every client and sitting down with a few of them for long talks. Neither option gives her what she needs.

Pacific Community Ventures (PCV), a community lender, faced the same research tradeoff. A multiple-choice survey could reach hundreds of clients at once, but it reduced their answers to checkboxes. One-on-one conversations captured real depth, but they reached only a handful of people.

Sachi Shenoy, PCV's Chief Data Officer, described the loss: "We could send standard surveys out at scale, but you don't get into the real nuance. You don't lift people's voices and their stories in that format." PCV's answer was AIKKA, a smartphone tool in which clients speak their answers to open-ended questions and Claude tags each transcribed response for sentiment, emotion and theme.